Anthropic's `k12-lesson-plan-creation` skill restricts when Claude may name a curriculum. If the loaded subject reference file identifies a source curriculum, such as IM (Illustrative Mathematics) for math or OpenSciEd for science, and the teacher is not curriculum-confirmed for it, Claude must never name that curriculum in the output or in any chat message. The ban reaches headers, footnotes, rationale sections, facilitation notes and the message presenting the artifacts. Data from the Learning Commons Knowledge Graph connector informs the design without being cited.